**Pie chart requests and tick label thresholds in Claude Code**

Under 10,000, y-axis tick labels should be printed in full; horizontal tick labels should be printed in full under a million, where they fit. A request for a pie or donut chart is met with ranked bars or a segmented bar showing its values. All of this guidance comes from Claude Code's bundled dataviz skill, as updated in version 2.1.314.